Expected savings are not enough to justify a latency lever that costs money. After a developer's Claude application is tested with the lever and its offsetting savings together, the total per task has to come in within the cost limit as measured, and quality has to hold up. Passing both checks is what qualifies the pairing in `/claude-api latency-optimize`; otherwise the lever is still reported, with what it would cost.